`discovery_clarifications` is the object in `intervention_metadata.json` where the clinical-trial-protocol skill (Anthropic's anthropics/healthcare GitHub repository) stores answers to the optional discovery questions of Step 2.6 of initialization. Its possible fields are:

```json
"discovery_clarifications": {
  "phase": "e.g., Phase 1, Phase 2, Phase 3 (for drugs)",
  "setting": "e.g., hospital, home, ambulatory",
  "mechanism": "e.g., checkpoint inhibitor, electrical stimulation, etc.",
  "comparator": "e.g., placebo, standard of care, active control",
  "additional_details": "Any other clarifications from Step 2.6"
}
```

Only fields that those questions actually clarified are included. When no questions were asked, the object can be omitted or left as `{}`.